**Same files or changed files after a scan error?**

Whether unchanged files deserve another scan depends on why the first one errored. If it was never completed, or its result has since gone, getting a new scan is the right move, and Claude Platform's Plugins API marks this case with `reason` `scan_did_not_finish`. If the archive itself was rejected or could not be processed, the contents went unchecked and a rescan changes nothing. That case needs a fixed archive stored as a new version, and it is marked `scan_invalid_archive`. Hyphens replace the underscores in both values under the `ce-plugins-2026-09-01` beta.